A general counsel at a mid-sized company has a newly published rule to read and wants to see where it differs from what the company says and does today. Separately, he suspects the public privacy statement has fallen behind how the business actually operates.

Each concern has its own command in the privacy-legal plugin of Anthropic's Claude for Legal repository. `/privacy-legal:reg-gap-analysis` diffs a regulation against current policy and practice, meaning that it compares the two sides to show the differences. `/privacy-legal:policy-monitor` keeps the privacy policy current with practice. The first starts from an outside regulation, while the second compares the company's own policy with its own practice.

Any characterization of regulatory guidance that the plugin offers is an aid to his analysis, not Anthropic's view of the law. The outputs are drafts for attorney review.